**I've been poking around the Zoom plugin in Anthropic's knowledge-work-plugins repo. I assume the iOS Video SDK skill is one I invoke myself, the way I'd run `/debug-zoom`?**

No, its front matter says otherwise. The `zoom-video-sdk-ios` skill in the partner-built Zoom plugin is marked `user-invocable: false`, and it lists five trigger phrases:

```yaml
name: zoom-video-sdk-ios
user-invocable: false
triggers:
  - "video sdk ios"
  - "zoom video ios"
  - "ios custom video"
  - "xcframework video sdk"
  - "ios video session"
```

Four of the phrases contain "ios", while "xcframework video sdk" does not. The `/debug-zoom` command you mention is one of the plugin's explicit slash workflows, listed in its README for triaging a broken Zoom integration.